**One invoicing product, customers on three clouds**

Each customer of a small invoicing vendor wants Claude reached through the cloud they already use, and the vendor's engineer has begun hand-writing an HTTP adapter per provider.

Besides the direct Claude API, the Anthropic TypeScript SDK supports cloud platforms through separate npm packages, each with its own client:

| Platform | Package | Client |
|---|---|---|
| Amazon Bedrock | `@anthropic-ai/bedrock-sdk` | `AnthropicBedrockMantle`, `AnthropicBedrock` |
| Claude Platform on AWS (beta) | `@anthropic-ai/aws-sdk` | `AnthropicAws` |
| Claude Models on Google Cloud (Google managed) | `@anthropic-ai/vertex-sdk` | `AnthropicVertex` |
| Claude Models on Google Cloud (Anthropic managed) | `@anthropic-ai/google-cloud-sdk` | `AnthropicGoogleCloud` (beta client) |
| Microsoft Foundry | `@anthropic-ai/foundry-sdk` | `AnthropicFoundry` |

She installs the package that matches each customer's platform with `npm install`. Amazon and Google each appear twice, so the cloud's name alone does not settle the choice. She needs to ask which of the two offerings the customer uses.